**Claude Sonnet versions by platform for adaptive thinking**

Claude Sonnet comes in four versions that support adaptive thinking, meaning that Claude chooses per request whether to reason and how much. Messages API coverage on three platforms looks like this:

| Model | Google Cloud (Google managed) | Foundry (hosted on Anthropic) | Foundry (hosted on Azure) |
| --- | --- | --- | --- |
| Claude Sonnet 5.6 | Listed | Listed | Listed |
| Claude Sonnet 5.5 | Listed | Listed | Listed |
| Claude Sonnet 5 | Listed | Listed | Listed |
| Claude Sonnet 4.6 | Listed | Listed | Not listed |